**Q: So one person got Capitec's new internet banking to pilot, but more engineers had to finish it for release. Correct?**

Correct. A single engineer working with Claude Code brought the rebuild to staff pilot, and six engineers then hardened it for release in November 2026, according to Anthropic's case study on the South African bank. Capitec learned as much about people as about code from the project. Group CIO Andrew Baker said, "The engineering challenge was easier than the human challenge." His explanation was that the result caught the bank unprepared: "We weren't braced for the fact it was going to be successful."